The small-group rooms already exist in Tomás's iPad app for a community choir, but he has no way yet to start them, place a singer with the altos, or bring everyone back together. In the Zoom iOS Meeting SDK, running the rooms is a separate job from creating them. The Zoom plugin's breakout rooms reference (in anthropics/knowledge-work-plugins) gives that job to the `MobileRTCBOAdmin` helper, fetched from the meeting service with `getAdminHelper`. Its `openAllRoomsCompletion:` opens all rooms, `assignUser:toRoom:completion:` puts one user in one room, and `closeAllRoomsCompletion:` closes all rooms. Each takes a completion block with an `NSError`, and the example treats a missing error as success.

```objc
MobileRTCBOAdmin *boAdmin = [meetingService getAdminHelper];

[boAdmin openAllRoomsCompletion:^(NSError *error) {
    if (!error) {
        NSLog(@"Rooms opened");
    }
}];

[boAdmin assignUser:userId toRoom:roomId completion:^(NSError *error) {
    if (!error) {
        NSLog(@"User assigned");
    }
}];

[boAdmin closeAllRoomsCompletion:^(NSError *error) {
    if (!error) {
        NSLog(@"Rooms closed");
    }
}];
```